An Owner who removes an egress address and sees a Claude Enterprise MCP tunnel client stay connected is seeing expected timing. The edit takes effect when that client next connects, which occurs within 24 hours. The reason is that Anthropic compares the address at two events, a setup run and a tunnel client connection, against the organization's Claude IP allowlist.